Connecting to an MCP server and declaring an MCP toolset are separate pieces of configuration for an agent in Claude Managed Agents. Consider an agent with the agent toolset, one custom tool and one MCP integration. Its three tool-related entries (agent toolset, custom tool, MCP toolset) all belong in a single array, `tools`. The connection to the server is recorded apart from them, in `mcp_servers`. Neither array is required when the agent is created.